**Telling a skipped question from a real reply**

Lucía's travel-planning app shows its agent's clarifying questions with a "Skip" button. Her analytics count every response as an answer, so skips inflate the numbers. Her workaround, matching the reply text against a fixed sentence, breaks whenever the wording changes.

The TypeScript Agent SDK handles this for its built-in `AskUserQuestion` tool, which asks users clarifying questions during execution. Reporting a skip has two parts. The application describes the skip in words in the `answers` field. To tell a skip from an answer in the `tool_use_result` field, it also sets the `unanswered` field on the skipped question's entry in `updatedInput.annotations`, for example `{ unanswered: "skipped" }`.

The second part has a condition: set `unanswered` only when `SDKSystemMessage.capabilities` lists `ask_user_question_unanswered_v1`. Lucía checks that list first, and when the capability is missing she omits `unanswered` and describes the skip in `answers` alone.